**Are there Claude Platform on AWS organizations that can't use the Request higher limits form at all, even with the right IAM permissions?**

Yes. The Claude Console form is unavailable when an organization has HIPAA readiness enabled, has a Zero Data Retention (ZDR) arrangement, or has customer-managed encryption keys (CMEK) turned on. Holding both IAM actions, `aws-external-anthropic:ListAccountRateLimitIncreaseRequests` and `aws-external-anthropic:CreateAccountRateLimitIncreaseRequest`, doesn't help. The **Rate limits** page shows **Contact sales**, or the form returns an error on sending.

Such an organization gives the details that the form would collect (models, peak tokens per minute, reason, expected monthly spend, contact email) to its Anthropic account representative or to Anthropic support at https://support.claude.com. Organizations that can use the form may take this route too.